**I only have an old Hotmail address, no company account. Isn't Claude's Microsoft 365 connector just for businesses with an IT department?**

A Hotmail address works. On Free, Pro, Max, and Ultra plans, you can connect a personal Microsoft account to Claude, such as an Outlook.com, Hotmail, Live, or MSN account, and no admin has to set anything up. The connection covers Outlook and OneDrive. Claude can also draft and send emails, manage calendar events, and create and update files in that account. Your plan is the limiting condition: people on Team and Enterprise plans aren't shown the personal account option. Only one Microsoft account can be connected at a time.